**Permission rules that survive a worktree or a resume in Claude Code**

Deny and ask rules gained persistence in two situations on January 6, 2027, with Claude Code 2.1.361. First, rules set for one session only stay in force when that session is resumed. Second, a `.claude/settings.json` file that git ignores or does not track passes its `permissions.deny` rules, along with most of its `permissions.ask` rules, to sessions started with the `--worktree` option.